A property manager has a dozen lease agreements out for signature and would like to ask, in ordinary words, how they are coming along. The Signeasy plugin, listed in the Claude marketplace at claude.com/marketplace/plugins/signeasy, is meant for this kind of question. Its tagline is "Track contract status, activity, and signers."

According to the listing, Signeasy lets a user check three things using natural language: contract status, recent activity and signer progress. The property manager could therefore phrase a request as a plain sentence, such as asking what has happened on the leases lately or how far the signers have got. To begin, she would go to the Signeasy page in the Claude marketplace and use its Add to Claude link, which opens in a new tab.